**Do I need one of the newest models to use outcomes in Claude Managed Agents, or will Haiku and older Opus versions do?**

Outcomes, which let an agent iterate toward a rubric-graded result in Claude Managed Agents (beta, header `managed-agents-2026-04-01`), support twenty models, including Haiku and older Opus versions:

- **Fable:** `claude-fable-5-2`, `claude-fable-5-1`, `claude-fable-5`
- **Mythos:** `claude-mythos-5-2`, `claude-mythos-5-1`, `claude-mythos-5`, `claude-mythos-preview`
- **Opus:** `claude-opus-5-6`, `claude-opus-5-5`, `claude-opus-5`, `claude-opus-4-8`, `claude-opus-4-7`, `claude-opus-4-6`, `claude-opus-4-5-20251101`
- **Sonnet:** `claude-sonnet-5-6`, `claude-sonnet-5-5`, `claude-sonnet-5`, `claude-sonnet-4-6`
- **Haiku:** `claude-haiku-5-5`, `claude-haiku-4-5-20251001`

Two of the IDs carry a date suffix, `claude-opus-4-5-20251101` and `claude-haiku-4-5-20251001`, so copy those exactly as written.